For months, a greenhouse monitoring service built on .NET has talked to Claude through raw HTTP requests and hand-built JSON strings. Now the grower wants Claude to check humidity sensors and open vents by calling the service's own functions, and the home-made wrapper is getting hard to extend.

Anthropic has an official SDK for C#, which replaces that wrapper for the Claude API. It supports tool use, where Claude calls tools that the application defines, through the Messages API. The sensor check and the vent control each become a tool. To avoid writing the repeated cycle of executing tools and returning their results, the developer can use `BetaToolRunner`, which runs tool execution loops automatically. `BetaToolRunner` is in beta.

```csharp
using Anthropic;                 // AnthropicClient
using Anthropic.Models.Messages; // Tool*, ToolUseBlock, ToolResultBlockParam
using Anthropic.Helpers.Beta;    // BetaToolRunner (beta)
```